**How to list the Slack channels and workspaces a Claude Tag Bundle is attached to**

This procedure uses curl against the List Bundle Targets endpoint of the Claude API, which is in beta. A Bundle Target is a Slack channel or Slack workspace, owned by your organization, that a Claude Tag Bundle is attached to.

1. Put the Bundle's identifier in a shell variable named `BUNDLE_ID`. It fills the `bundle_id` path parameter, which is a string, and it should start with `capp_`.

2. Put your API key in `ANTHROPIC_API_KEY`. The request passes it as a Bearer token in the `Authorization` header.

3. Send the request:

```bash
curl https://api.anthropic.com/v1/organizations/claude_tag/bundles/$BUNDLE_ID/targets \
    -H 'anthropic-version: 2026-10-21' \
    -H 'anthropic-beta: experimental-claude-tag-2026-10-21' \
    -H "Authorization: Bearer $ANTHROPIC_API_KEY"
```

The endpoint accepts two optional headers, both used above. `anthropic-version` takes a string, here `2026-10-21`. `anthropic-beta` takes an array of AnthropicBeta values, here the single value `experimental-claude-tag-2026-10-21`.

4. Read the entries in `data`. An example 200 response holding one Slack channel target looks like this, with placeholder strings for the identifiers:

```json
{
  "data": [
    {
      "id": "id",
      "created_at": "2019-12-27T18:11:19.117Z",
      "slack_channel_id": "slack_channel_id",
      "type": "slack_channel"
    }
  ],
  "next_page": "next_page"
}
```

This example entry has four fields: an `id`, a `created_at` timestamp, a `slack_channel_id`, and a `type` of `"slack_channel"`.

5. Remember the page size. With no `limit` query parameter, as in the command above, each page holds up to 20 items. Any number between 1 and 100 can be requested instead.